**My untagging tool for Claude projects should skip mandatory tags. Will the Admin API at least block me if I hit one?**

It won't block you, and it won't warn you either. The Admin API (project tags are in beta there) doesn't say which tag keys your organization requires on newly created projects. An Admin API key with the project tag scopes is also allowed to remove the value of a required key, although people in claude.ai can only change that value.

The requirement is set by an organization owner on the claude.ai tags page, https://claude.ai/admin-settings/tags. Ask an owner which keys are marked as required, and have your tool skip those keys by name.